Moving faster from a signal to an insight and then to an action is the benefit that one Claude marketplace listing claims for teams. The listing names the work the product was built for as solution engineering, revenue operations, sales research, account planning and prospecting. The product described this way is the D&B Hoovers connector for Claude.